A Claude Code deep link is a URL that begins with `claude-cli://`. Clicking one opens Claude Code in a new terminal window. The URL can carry two pieces of information: a working directory for the session and a prompt to pre-fill. Claude Code places that prompt in the input box but does not submit it. Nothing is sent until the user presses Enter.